**CORS enforcement: Claude for M365 compared with Claude Desktop and Claude Code**

CORS (cross-origin resource sharing) matters for connectors in the Claude for M365 add-in, while Claude Desktop and Claude Code don't enforce it. As a result, an MCP server can work in either of those two apps and still fail as a connector in the Office add-in on a third-party platform deployment. When that happens, check the server against the add-in's CORS requirements for connectors. Success in Claude Desktop or Claude Code doesn't show that those requirements are met.